**Q: I'm trying to trace an invite from start to finish in our Claude Enterprise audit logs. What events should I search for, and which ones show the role or email?**

The invite events are `org_user_invite_sent`, `org_user_invite_re_sent`, `org_user_invite_accepted`, `org_user_invite_rejected` and `org_user_invite_deleted`. Removing a user from the organization is logged as `org_user_deleted`.

Their event info differs:

- Accepted and rejected: `invited_role`
- Deleted invite: `invited_role` and `invited_email_address`
- Re-sent: `invited_role`, `invited_email_address` and `invite_uuid`

No event info fields are listed for `org_user_invite_sent` or `org_user_deleted`. The accepted, rejected and deleted invite events use the `invite` entity, whereas `org_user_invite_re_sent` and `org_user_deleted` use the `account` entity.